**Q: We sandbox jobs that upload very large files through srt with TLS termination. Node or Bun?**

Node, if a sandboxed process may upload more than the host can hold; that is the advice in the README of Anthropic Sandbox Runtime (srt). With `tlsTerminate`, Node's runtime holds back a request body when the upstream is not reading. Under Bun, the proxy pauses a tunnel itself at 4 MiB of buffered request body, or once the shared 256 MiB is used, but this works only on a connection handed to it by its host. The proxy that `SandboxManager` runs accepts its own connections, and Bun keeps reading them while paused. An upload to a stalled upstream is therefore buffered in the SRT process without bound, which the README calls a limitation of the runtime.